**Creating and listing environments from Go**

One Claude API path, /v1/environments, serves two jobs: POST creates an environment and GET lists environments. In the beta namespace of the Anthropic Go SDK, creation takes `anthropic.BetaEnvironmentNewParams` and yields a single `*anthropic.BetaEnvironment`, whereas listing takes `anthropic.BetaEnvironmentListParams` and yields `*pagination.PageCursor[anthropic.BetaEnvironment]`. The creating call is `client.Beta.Environments.New`, and the listing call is `client.Beta.Environments.List`.

```go
// newParams is an anthropic.BetaEnvironmentNewParams
env, err := client.Beta.Environments.New(ctx, newParams)

// listParams is an anthropic.BetaEnvironmentListParams
page, err := client.Beta.Environments.List(ctx, listParams)
```